**Got a 503 on a customer-billed request. Was anyone charged?**

*Using the linked billing beta on the Claude API, I received 503 `overloaded_error`. Is a retry okay, or might my customer pay twice?*

Go ahead and retry. In Claude Platform linked billing, this error means the Claude API couldn't confirm whether it can bill the customer, so it didn't serve the request and didn't bill it. Retry with backoff, and if the response includes a `retry-after` header, wait at least as long as it says before the next attempt. You can also see this 503 on a request that bills no customer: that happens when the Claude API can't read your own organization's billing settings.